**The context indicator and `/compact` in the Claude Code VS Code extension**

The context indicator in the prompt box shows how much of the context window you have used, which tells you how full the conversation is. By default it appears only once more than half is used. When the conversation needs room, it compacts automatically. Typing `/compact` in the prompt box compacts it sooner.